Dictation and model training

Dictation on the Claude mobile apps converts a spoken prompt to text. On consumer products such as Claude Free, Pro and Max, Anthropic does not use the user's voice from dictation to train its models. The transcribed text is a separate matter: it may be used if the user has allowed their chats or coding sessions to be used to improve Claude.